**For Defender ASR, I figured one certificate indicator for Anthropic would cover everything they sign as a publisher. Is that enough for Claude Desktop?**

No. A Microsoft Defender for Endpoint certificate indicator matches a single certificate rather than the publisher name. To allow the Claude Desktop agent helper on Windows this way (the helper is the signed binary that runs chats, tasks, and Code sessions), create one indicator per Anthropic certificate. The SHA-1 thumbprints are:

- Issued October 2026: `60C2D9C51F09822FFF4F194DE9EEDB67451292D1`
- Issued October 2025: `0D7581D2C51C59DF686C3000C70BF543F9F6C6CB`

Each time Anthropic renews its signing certificate, you'll have to add another indicator.